A developer who serves end customers through Claude Platform on AWS and wants to attribute requests to them needs somewhere to create a user profile for each customer. That place is the developer's organization on Claude Platform on AWS. The creation call goes to that platform's base URL and is authenticated the way the platform authenticates its requests. Before making the call, confirm that the principal sending it has been granted the user profile IAM actions, which it needs.